A property investor has a building under consideration and little time. He needs to research the tenants, value the asset and check the analysis for mistakes, and he asks whether software has sped up work like this on a real deal.

Anthropic's case study on Crunched, an AI Excel analyst built on Claude, describes such a case. One real estate investor using Crunched cut a deal-specific task from 10 hours to 1 hour, a 10x speed improvement. The task combined automated model building with web-based company research. The case study's headline states the result as 10+ hours reduced to 1 hour for core workflows of a $100M real estate transaction analysis. The workflows it lists are tenant research, valuation model building and analysis error validation.